`cost_usd` in a `/claude-api hillclimb` run, the loop that tunes a Claude-powered app against an eval, is a derived cost figure. If the full report viewer is on disk, the viewer derives it. If the viewer is absent, the model running the loop computes it from each result row's `model` × `usage`. The origin makes no difference downstream: the status table's `$/run` and `spend` columns are both filled from `cost_usd`.